**Untrusted input and powerful tools**

Untrusted input, in Claude Managed Agents (beta), is text that someone outside your team can write: webpages, search results, support tickets, emails, repository files, uploads, MCP server results, custom tool results that carry outside text, and end-user messages that you relay. Powerful tools are `bash`, `write`, `edit`, `web_fetch`, `web_search`, MCP tools and custom tools that write or send data, and any tool that uses a credential. Text in untrusted input can tell the agent to use a powerful tool it holds, so check the agent's tools and credentials whenever it reads such input.